**Claude Code content at the Tokyo event: basics, or large-scale use?**

Large-scale use is how Anthropic framed it. For Code with Claude Tokyo, the developer event it scheduled for 10 June 2026, Anthropic described the Claude Code topic area as being about how teams run Claude Code at scale. It named four subjects within that area: long-horizon tasks, multi-repo work, parallel agents, and the infrastructure around them. Claude Code was one of three topic areas for the event, the others being Research and Claude Platform. Anthropic also says that Code with Claude as a whole has sessions tailored to people just getting started with Claude as well as to experienced builders.